**Q: Every one of our agents has a unique name that shows up in the logs. So we've got agent identity covered, haven't we?**

Not by the standard in Anthropic's guide "Zero Trust for AI Agents", which calls unique identifiers alone a labeling exercise. Its Foundation tier, the minimum viable security level, now requires those identifiers to be cryptographically rooted so that identity forgery is actually hard. The guide adds that cryptographic identity is what makes non-repudiation possible, meaning an action is provably tied to the agent that took it. Hardware-backed identity is stronger still, and Anthropic says it increasingly recommends it as the target state for any production system reachable from the internet.